The `__version__` attribute on the `anthropic` module reports which release of the Anthropic Python SDK is in use while the program runs. Printing it is the way to determine the installed version, for example after an upgrade that did not bring the features you were expecting:

```python
import anthropic

print(anthropic.__version__)
```